**On-call runbook: the advice column is blank or shows `redacted`**

*Applies to:* our session viewer for Claude Managed Agents (beta) agents with an advisor, the model that the primary thread consults mid-turn through a thread named `anthropic.advisor`.

**Step 1. Check whether a delivery event exists.** Look on the primary thread for `agent.thread_message_received` from the advisor. Do not infer delivery from `session.thread_status_idle` (`stop_reason: end_turn`) or `session.thread_status_terminated`. Those two typically follow the advice, after the thread has been created and started running, but the advice may also land after them. If the column was filled in at the idle or terminated event, keep reading the stream and update the row when the message arrives.

**Step 2. Read the content.** A value of `[{"type": "redacted"}]` is normal when the advisor is Claude Opus 5.6 (`claude-opus-5-6`), the default choice. That model is a redacted advisor: the agent reads its advice server-side and the client gets the placeholder. Nothing is broken, so close the alert.

**Step 3. Answer requests for readable text.** Find the agent's own model, since it decides what is possible.

- For an agent on `claude-opus-4-8` or below, a plaintext advisor such as `claude-opus-4-8` is valid, and its advice is readable by the client.
- For an agent on Claude Opus 5 and later, Claude Sonnet 5.5 and later, Claude Fable 5.1, Claude Fable 5.2, Claude Mythos 5.1 or Claude Mythos 5.2, only redacted advisors can pair, and readable advice is unavailable.

In the second case, do not swap in `claude-opus-4-8` as the advisor, because that pairing is invalid. Tell the requester that the viewer can show that a consultation happened but not what the advisor said.